A cycling-route planner tells its agent to put the region and date at the end of each job title, then parses them out for a history page. On long titles the date is missing.

The cut comes from the server. In Claude Managed Agents, dynamic workflows (beta) let an agent write a program that runs many agents. One execution is a workflow run, and the stages of a run are its phases. The server shortens a run's or a phase's `name` to 64 characters and its `description` to 256 characters. The C# and Go SDKs call these fields `Name` and `Description`.

The developer can ask the agent to keep titles within 64 characters, or to move the region and date into the `description`, which has four times the room.